Three sessions were dropped from an average, and six others supplied it, when Anthropic measured prompt caching across 45-minute pauses on August 26, 2026. The dropped sessions never resent a cache-refreshing request, and rate-limit refusals cost them some of those requests. The six that counted repeated a refused request inside two seconds and averaged $0.71 USD per 5-issue session. That number is the cost of the keep-alive setting (a 5-minute cache refreshed with `max_tokens: 0` requests) on Claude Fable 5.1.